**Reviewing a colleague's Bedrock ZDR checklist. It never mentions our Claude Platform workspaces. Is something missing?**

Possibly. Find out whether the Anthropic organization you're linking has Legacy ZDR and whether it also serves end customers on Claude Platform. If both are true, accepting the terms for Amazon Bedrock turns on zero data retention (ZDR) on Claude Platform too, in every workspace of that organization that doesn't have 30-day retention.

ZDR may be offered only to eligible end customers, so that traffic has to be separated first. Add the item to the checklist ahead of the access request, since the admin accepts the terms within 10 minutes of the Verification Portal opening and the separation must be complete by then.